**Model catalog settings in Claude Desktop on 3P**

The model catalog has two settings in Claude Desktop on 3P, the third-party deployment of the app. Model catalog metadata is controlled by the key `modelCatalogEnabled`, and the catalog's URL is supplied by the key `modelCatalogUrl`. Both are Connection settings. Unlike neighboring model keys such as `inferenceModels`, these two are not marked as also working with the Admin Console.